**A plugin declares `"latest"` as its version, and the Plugins API returns `null`**

Declaring `"version": "latest"` does not stop an upload to the Claude Enterprise Plugins API, because `version` is never a reason for refusal. The reported value is `null`, though, since the string does not begin with a digit. The same `null` results from more than 64 characters, from anything besides ASCII letters, digits, `.`, `+`, and `-`, or from a `version` that went unrecorded. A string like `"v1.4.0"` loses its single leading `v` (or `V`) and reads `"1.4.0"`. This reported value is `manifest_version`, and it carries no uniqueness guarantee.